After a file has been uploaded with `client.beta.files.upload`, a Claude Managed Agents session still needs to be told which file to mount and at what path. Both details are supplied at session creation. A TypeScript caller pairs the file's ID with a mount path such as `/data.csv` and puts that entry in the `resources` parameter of the beta `client.beta.sessions.create` call.

```typescript
// agent, environment and file already exist
const session = await client.beta.sessions.create({
  agent: { type: "agent", id: agent.id, version: agent.version },
  environment_id: environment.id,
  async_tools: { type: "enabled" },
  resources: [
    { type: "file", file_id: file.id, mount_path: "/data.csv" },
  ],
});
```